`linkedin-ads-audit` is one of the skills in the LinkedIn Ads Optimizer – Automations.app plugin from the Claude marketplace. It audits LinkedIn Advertising in Campaign Manager. The areas it examines are B2B campaigns, lead generation, targeting, creative, conversion measurement and qualified pipeline. Like the plugin's other skills, it is described in the listing as read-only.